All a model-picker menu in a screenwriting app has to do is show available Claude models, yet its role turns out to read batch results too. The role has `AnthropicReadOnlyAccess` on Claude Platform on AWS. That policy, along with `AnthropicInferenceAccess` and `AnthropicLimitedAccess`, includes the `Get*` and `List*` wildcards. A principal with any of the three can read every API resource, with one exception: resources under Safety Cases.

To restrict reads beyond that, replace the managed policy with a custom policy naming only the actions the principal needs. For the menu, the statement could be:

```json
{
  "Effect": "Allow",
  "Action": [
    "aws-external-anthropic:GetModel",
    "aws-external-anthropic:ListModels"
  ],
  "Resource": "arn:aws:aws-external-anthropic:us-west-2:123456789012:workspace/wrkspc_01AbCdEf23GhIj"
}
```

With API key authentication, also allow `aws-external-anthropic:CallWithBearerToken` on `Resource: "*"`.